Turning an eval's token counts into dollars requires a rate for the model on each row. In the `/claude-api build-eval` workflow for Claude apps, tokens written to the prompt cache are costed at 1.25 times the model's input rate. The full report viewer ships with a built-in price table, but some models may be absent from it. For those, the developer provides input and output rates keyed by model id in `_state.json`, using the map `prices: {model_id: {in, out}}`.